"Build and share AI-powered apps with Claude" is an Anthropic article dated July 25, 2025, filed under the Claude apps product. It introduced the ability to build, host, and share interactive AI-powered apps directly in the Claude app. Anthropic framed the launch around developers, saying they could now iterate faster on their AI apps without worrying about the complexity and cost of scaling for a growing audience.